# Code Review: A Spend Cap Branch That Never Runs (Claude API, Python SDK)

**Submitted code**

```python
try:
    client.messages.create(
        model="claude-opus-5-6",
        max_tokens=1024,
        messages=[{"role": "user", "content": "Hello, Claude"}],
    )
except anthropic.RateLimitError as e:
    print("Rate limited")
except anthropic.EnforcedSpendLimitReachedError as e:
    print("Monthly spend cap reached")
```

**Comment 1: the order hides a case.** When the monthly spend cap is hit, the Messages API answers with HTTP 429 and the error code `enforced_spend_limit_reached`. Because `anthropic.RateLimitError` is the branch for status 429 and it comes first here, it captures the spend cap error as well, and the user sees "Rate limited". The narrow branch belongs above the broad one.

**Comment 2: two kinds of failure are unhandled.** Nothing covers a call that gets no response, and nothing covers other error responses. Add `anthropic.APIConnectionError` and then `anthropic.APIStatusError`.

**Comment 3: the output discards useful fields.** An `APIStatusError` holds the HTTP status in `status_code`, `error.type` in `type`, and `error.message` in `api_message`. It also has `error_code` (from `error.details.error_code`) and `details` (from `error.details`) when the response includes them, plus `request_id`.

**Revised code** (needs the latest SDK version)

```python
try:
    client.messages.create(
        model="claude-opus-5-6",
        max_tokens=1024,
        messages=[{"role": "user", "content": "Hello, Claude"}],
    )
except anthropic.EnforcedSpendLimitReachedError as e:
    print("Monthly spend cap reached:", e.api_message)
except anthropic.RateLimitError as e:
    print("Rate limited. Request ID:", e.request_id)
except anthropic.APIConnectionError:
    print("Connection failed")
except anthropic.APIStatusError as e:
    print(e.status_code)
    print(e.type)
    print(e.api_message)
    print(e.error_code)
    print(e.details)
    print(e.request_id)
```

The sequence now reads one code, one status, no response, everything else. Any branch added later for another error code should likewise sit above the broader branches.